**Configuration home in Claude Code**

Your configuration home is your home directory, or a directory whose `.claude` subdirectory you've set as `CLAUDE_CONFIG_DIR`. When you start Claude Code there, it applies that folder's `.claude/settings.local.json` right away, without running git or waiting for workspace trust. An exception exists: if that `CLAUDE_CONFIG_DIR` directory sits inside a git repository and Claude Code keeps your local settings at the repository root instead, it holds the rules like anywhere else.